Audio/video, chat, webinar Q&A, closed captions, polling, breakout rooms and nonverbal feedback are all enabled by default when a web app embeds a meeting through Zoom's Meeting SDK Web Client View. Each has its own boolean option on `ZoomMtg.init()`, in the same order: `isSupportAV`, `isSupportChat`, `isSupportQA`, `isSupportCC`, `isSupportPolling`, `isSupportBreakout` and `isSupportNonverbal`. The Zoom plugin's Client View skill gives `true` as the default for every one of the seven, so an option needs a value of `false` only when that feature should be off.

```javascript
ZoomMtg.init({
  leaveUrl: '/meeting-ended',
  isSupportBreakout: false
});
```